Suppose a Windows Zoom app is happy to let the SDK draw its main meeting view, since that is the easy route, yet still needs raw frames for a few specific jobs such as recording or a single pop-out window. The Zoom plugin's Meeting SDK (Windows) skill, in Anthropic's knowledge-work-plugins repository, handles this by creating an `ICustomizedVideoContainer` for the main view and also calling `createRenderer()` and `subscribe()` for raw data on specific users, with both running simultaneously. The skill's name for this combination is the Hybrid approach.